GetSearchablePDF is a connector listed in the Claude marketplace. Its job is to turn scanned PDFs into searchable PDFs within the chat. It does this by adding a text layer to the file, so that the text can be searched, selected and copied. Besides scanned PDFs, the connector accepts images in two formats, PNG and JPEG, and adds the same kind of text layer to them.